`SessionCreateParams` is the one argument taken by `create` on `client.beta().sessions()`, the Anthropic Rust SDK call that starts a Claude Managed Agents session. Managed Agents is in beta, and methods under `client.beta()` add the beta header themselves. The call is awaited, and the session it returns carries its identifier in the `id` field.

```rust
use anthropic::types::beta::sessions::SessionCreateParams;

let params = SessionCreateParams::builder()
    .agent(&agent_id)
    .environment_id(&environment_id)
    .build();
let session = client.beta().sessions().create(params).await?;
println!("{}", session.id);
```

Among the cloud platform clients, only `platforms::aws` and `platforms::google_cloud` have this method.